The OpenSEO plugin for Claude, a search engine optimization (SEO) plugin in the Claude marketplace, lists a tool called `create_project` among its tools. Three more of its tools concern rank tracking:

- `create_rank_tracker`
- `add_rank_tracking_keywords`
- `estimate_rank_tracker_cost`

Going by their names, these three cover creating a rank tracker, adding keywords for rank tracking and estimating a rank tracker's cost.